The earlier-model image limits on the Claude API apply to models that precede Claude Opus 4.7, such as Claude Opus 4.6 and Claude Opus 4.5. A computer use screenshot for one of these models can be at most 1,568 pixels on the long edge and approximately 1.15 megapixels in total. Those two example models support computer use only through the `computer_20251124` tool version, which requires a beta header. Claude Opus 4.7 and later models have higher limits, so these figures do not describe them.